To get a response of up to 300,000 tokens from Claude Opus 5.5 in Python, build a `Request` with `max_tokens=300_000` and submit it as a Message Batch under the extended output beta. `Request` comes from `anthropic.types.beta.messages.batch_create_params`, and `MessageCreateParamsNonStreaming` comes from `anthropic.types.beta.message_create_params`. The submitting call is `client.beta.messages.batches.create`, with `output-300k-2026-03-24` in its `betas` list.

```python
from anthropic.types.beta.message_create_params import MessageCreateParamsNonStreaming
from anthropic.types.beta.messages.batch_create_params import Request

client = anthropic.Anthropic()

request = Request(
    custom_id="long-form-request",
    params=MessageCreateParamsNonStreaming(
        model="claude-opus-5-5",
        max_tokens=300_000,
        messages=[
            {"role": "user", "content": "Draft a book-length history of bridge engineering."}
        ],
    ),
)

message_batch = client.beta.messages.batches.create(
    betas=["output-300k-2026-03-24"],
    requests=[request],
)
```